**A logical link that the MCP Data Layer did not check**

In February 2026, the Model Context Protocol (MCP) Data Layer did not enforce any link between a server's sampling, elicitation or roots request and a request from the client. The link was still mandatory in logical terms: `sampling/createMessage`, `elicitation/create` and `roots/list` had to correspond to a valid JSON-RPC Request Id from a client-to-server request. That MUST-level statement appears in SEP-2260, created 2026-02-16.